The Squarespace plugin for Claude lists 16 tools on its Claude marketplace page. They cover domains, products, orders and contacts: two tools concern domains, six concern products, two concern orders and four concern contacts. The remaining two are `account_websites_list` and `squarespace_list_store_pages`. Of all 16 names, `account_websites_list` is the only one that does not begin with `squarespace_`.